Time savings of 95-99% on R&D projects, and business users building production-ready tools on their own, are two of the key results with Claude that Anthropic reports in one of its customer stories. The company credited with them is Spring.new, whose platform runs Claude on Google Cloud's Vertex AI so that business teams can create applications from natural language prompts.